The server refuses the key. At a garden-supply retailer, a developer sent a pause request for her plant-catalog agent with `x-api-key: $ANTHROPIC_API_KEY`, as she had done before single sign-on was set up on the company's self-hosted Claude Managed Agents server.

A pause request accepts one of two credentials. The server API key, sent in `x-api-key`, is meant for a server without single sign-on, which is the default, or for times when no token can be obtained. However, the server's single sign-on settings can refuse that key.

The alternative is a single sign-on token that belongs to an administrator or to the agent's creator. Since she created the agent, her own token qualifies. She removes the `x-api-key` header and sends this one in its place, in the pause request and in later requests:

```bash
-H "Authorization: Bearer $ANTHROPIC_AUTH_TOKEN"
```